**I'm new to literature tools. Once I have Elicit set up with Claude, what can it do for me? Does it just hand back a list of papers?**

It goes further than a list. The Claude marketplace listing for the Elicit plugin describes three capabilities, all of them available programmatically. First, you can search for relevant literature using natural language queries, meaning questions or topics written in ordinary words. Second, you can create structured reports that extract data from papers and synthesize it across them. Third, you can retrieve the detailed results of those reports. Finding papers is therefore one part of what Elicit offers, and the report features cover pulling data out of several papers and bringing it together.